**Timeline: Jared Sires at Anthropic, from account executive to GTM Architect**

These stages follow Anthropic's June 5, 2026 article "How one Anthropic seller rebuilt his team's workflows with Claude Code." GTM stands for go-to-market.

**2024: joining Anthropic.** Sires came from a job as a startup account executive and had never written a line of code.

**The account executive period.** His book grew to 600 or 700 accounts, and he answered customer emails until 9 or 10 p.m.

**The first application.** With Claude Code he built CLAFTS, short for Claude Drafts, which lives inside Gmail and uses the Claude API to draft replies to customers. He estimated that it saved him two to three hours a day.

**A new role.** He became product manager of the go-to-market team, building Claude-powered tools for the sales organization and packaging them as a plugin in Claude Cowork.

**June 2026: working with engineers.** The article reported that his role had changed alongside the tooling. As a GTM Architect, he sat in design conversations with product engineers and helped shape new tools for the sales team. With the technical barrier dissolving, he said, he was "almost able to design more products and have senior engineers help me implement to the final stretch," and he could "augment and do more things."

**His view of the change.** Sires said that a year earlier he would have been "pretty surprised" to hear that he would be a go-to-market product manager at Anthropic, because he "never had the technical chops to be in these conversations." With Claude, he said, he could design and build things that improved his team's workflows as well as his own, which gave him room for more creative and strategic work.